"Interview Answer: Routing with zoom-general", a reference file of the partner-built Zoom plugin for Claude in anthropics/knowledge-work-plugins, gives an order of execution as the third step of its short answer:

```
zoom-general -> auth -> core product -> events/media
```

The `zoom-general` triage skill runs first. Auth follows, then the core product, and events or media come last in the sequence.